A subtitle-translation shop wants its overnight bulk job to hand declined lines to another model automatically, so nobody has to rerun them in the morning. The developer adds `fallbacks` to each request in a Claude API batch and gets two different failures in two tests.

Batches don't take `fallbacks`, the parameter that asks for server-side fallback. How the mistake surfaces depends on the beta:

- With a `server-side-fallback` beta, creating the batch fails with a 400 error that names the offending request.
- Without such a beta, that request comes back as an errored result.

The job should leave `fallbacks` out of batch requests and handle the retry itself. Refused requests are the ones with `result.type: "succeeded"` whose message has `stop_reason: "refusal"`, and the job can collect those after the batch finishes.